A nurse working night shifts, Priya would like to describe a stock purchase in one sentence during a break. Her worry is that an assistant might place the trade by itself before she has checked the numbers.

With the Interactive Brokers (IBKR) integration for Claude, the trade waits for her. A user who has connected an IBKR account can prompt Claude to draft trade instructions. The example in the Claude marketplace listing, where the symbol is illustrative and not a recommendation, reads:

"Buy 100 shares of AAPL at a limit of $200"

The drafted instructions are sent to the user's IBKR account for review and approval. According to the listing, "Claude never submits orders directly to the market." Priya therefore writes her prompt, Claude drafts the instruction, and she reviews it in her IBKR account and decides whether to approve it.